Three managers at an insurance company brought different worries to one planning meeting. The training lead wanted staff to learn AI that fit the company's real ways of working. The claims supervisor wanted paperwork-heavy reviews to move faster while experienced people still made the calls. The product head wanted something to sell, beyond savings. Anthropic's guide "Building AI agents for the enterprise" (April 30, 2026) lists material for each. It offers best practices for upskilling employees with AI that reflects how the organization actually works. It gives examples of how organizations can compress information-dense processes without sacrificing human-in-the-loop judgement and expertise, meaning people stay involved in decisions. It also provides guidance for building new product capabilities that generate revenue, not just reduce cost.